**Orchestrator log says "exited, but a process it started still has the hook's stdout or stderr open". Meaning?**

Your `spawn-runner` hook, which the orchestrator runs to start on-demand runners in a Claude Code self-hosted environment (public beta on Team and Enterprise plans), left a background process that is still attached to the hook's output streams. Roughly a second after the hook exits, the orchestrator logs `exited, but a process it started still has the hook's stdout or stderr open`. After that line it records at most 64 KB more of the process's output, tagged `[runner:hook:spawn-runner:after-exit jti=<order id>]`, and discards anything beyond that. When the orchestrator itself exits, the process's writes to those streams fail. Send the output to a file the hook's user can create:

```bash
your-background-command >> "$HOME/claude-runner.log" 2>&1 &
```